**Moving a service from SigV4 to an API key (Claude Platform on AWS)**

A service that counts tokens and sends messages on Claude Platform on AWS holds `CountTokens` and `CreateInference`, the IAM actions mapped to those routes. If it is going to present an API key (bearer token) instead of authenticating through AWS SigV4, it keeps both actions and gains a third that authorizes the authentication method. That third permission opens no route of its own. Its full name is `aws-external-anthropic:CallWithBearerToken`.